Nayid Orozco, AI Solutions and Delivery Manager at Prosper Global, was asked by Anthropic where AI takes the humanitarian sector from here. Orozco answered that AI can move the sector from one that consistently underutilizes the learning from its own work to one that uses that learning consistently and efficiently. Such a change, Orozco said, feeds better design, better implementation, and greater impact for people in the places where the work is done.